**Q: I'm building a test blood pressure reading in FHIR. I assume I put `mmHg` in both the unit and the unit's code?**

Not in the sample Observation from the `fhir-developer` skill of Anthropic's Claude for Healthcare plugin. In that FHIR R4 example the two values differ: inside `valueQuantity`, `unit` is `mmHg`, while `code` is `mm[Hg]`, with square brackets, from the system `http://unitsofmeasure.org`. What was measured is coded separately in the Observation's own `code` element, where systolic blood pressure is LOINC `8480-6` from the system `http://loinc.org`. The two elements look like this:

```json
"code": {"coding": [{"system": "http://loinc.org", "code": "8480-6", "display": "Systolic blood pressure"}]},
"valueQuantity": {"value": 120, "unit": "mmHg", "system": "http://unitsofmeasure.org", "code": "mm[Hg]"}
```